**Troubleshooting questions for a `400` on attributed Claude requests**

When a request made for an end customer gets a `400` `invalid_request_error`, start with three questions. Is the value malformed, like `not-a-profile` in place of a real `uprof_` ID? If you aren't on Microsoft Foundry, does the request come from the same organization as the customer's user profile? If you use a Foundry deployment hosted on Anthropic, is the organization holding your Foundry resource linked to the organization that created the profile? A problem with any of these can fail the user profile ID check.